A woman who has just bought a small home care agency finds that much of her week goes to phone calls, last-minute schedule changes and paperwork. She wonders whether any software is made for this kind of work in particular.

Zingage is one such product. It is an AI agent platform built specifically for home-based care, and it automates the operational back office for agencies. It serves private pay, Medicaid, hospice and skilled nursing models. Anthropic's customer case study describes Zingage as a North American healthcare startup that builds on the Claude Platform, with Claude powering its reasoning layer, and says that it automates care coordination for 400+ home care agencies. The study explains the need by describing home care as a 24/7 operation that runs on phone calls, last-minute staffing changes and complex regulatory compliance.